**Which `ant` version and tools to have ready**

Version 2.0 is the minimum for the `ant` CLI, and the CLI must be authenticated, either through `ant auth login` or with an `ANTHROPIC_API_KEY`. Alongside it, `jq` needs to be installed. These are the tools to have in place before starting the setup steps of Daily brief, the quickstart in Anthropic's `anthropics/claude-quickstarts` repository that posts a short brief to Slack every weekday morning.